Which evidence settles whether earlier reasoning survived on a Claude model with preserved thinking? Local comparison of captured requests cannot settle it. The bytes of media referenced by URL are invisible to that comparison, and so is any portion of the request that never made it into the capture, so real edits can slip past. The reverse error happens too, when a difference is reported that the API accepts. The Claude API's own response has neither weakness, which makes it the single ground truth for whether replayed `thinking` blocks remain valid.